**Q: Surely the speedup from coding agents is mostly that they type faster than I do?**

Anthropic locates it elsewhere. Its article on the key benefits of agentic coding, covering autonomous agents like Claude Code, says the gains extend far beyond typing assistance and stem from eliminating cognitive overhead in complex codebases. A simple feature might touch dozens of files: the API endpoint, data models, validation logic, database queries, frontend components, and tests. According to the article, agents trace a user action from the frontend through API layers to database queries and back, find every place a data structure change must propagate, and understand which tests need updating when an API contract changes. It says investigation that costs a developer hours takes agents minutes.